The EU Code of Practice on Transparency of AI-Generated Content, which Anthropic signed under Article 50(2) of the EU AI Act, shapes how Anthropic approaches those who build with Claude. Consistent with its commitments under the Code, Anthropic's goal is to support builders in meeting their own transparency obligations. It says it will share technical guidance on its marking and detection approach as that guidance becomes available. Builders should still assess independently what Article 50 requires of their products and services.